**Newbie confusion: I made an OAuth app in the Claude Console. Is that app's ID what Claude sends to my connector's authorize URL?**

It isn't. Supporting sign-up with Claude from a connector (a beta feature) involves two different client IDs. After a person clicks **Continue with Claude**, Claude sends the browser to your authorization endpoint like this:

```text
https://auth.example.com/authorize?response_type=code&client_id=CLAUDE_CLIENT_ID&...&idp_hint=claude
```

`CLAUDE_CLIENT_ID` stands for the ID that your server uses for Claude, because in this request Claude is the OAuth client asking your server for access to the person's account. Your OAuth app in the Claude Console has its own, different client ID. Don't expect that one to appear in Claude's request, and don't compare the two.